**Reference: default states for Claude Cowork and its built-in browser**

Owners of Team and Enterprise organizations manage Cowork itself and its built-in browser, the browser inside the Claude Desktop app, from different pages. The table shows where each setting lives and how it starts.

| Setting | Location | Standard default (Team and Enterprise) | Organization has enabled HIPAA |
|---|---|---|---|
| Cowork | Organization settings > Cowork | On | Off until an Owner turns it on |
| Built-in browser | Organization settings > Capabilities | On unless turned off | Off until an Owner turns it on |

The Cowork row refers to the **Enable for your organization** toggle, listed under **Cowork** at claude.ai/admin-settings/cowork. An Owner or Primary Owner who switches it off disables Cowork for every user in the organization. It governs whether Cowork is available at all. Permission for sessions to run in the cloud is a separate control.

The browser row refers to claude.ai/admin-settings/capabilities. Turning the built-in browser off has two effects: users can no longer open it, and Claude can no longer use it.

Two HIPAA situations need to be kept apart. In an organization that has enabled HIPAA, the built-in browser is merely off at the start, and an Owner can turn it on under Capabilities. With the HIPAA configuration applied to Claude Code (local mode) and Cowork (local mode), the built-in browser isn't available, and no setting brings it back.